**Side by side: attaching a CMEK key with and without Legacy ZDR**

Two Organization Admins on Claude Platform each attach a customer-managed encryption key (CMEK) from AWS KMS to a workspace in the Claude Console. Priya's organization has legacy zero data retention (Legacy ZDR). Tom's does not.

Both begin on the Data retention page by looking at their key in **Encryption keys**. Tom can't see that section at first, so he selects **Organization** in the dropdown menu at the top, and it appears. Each clicks **Verify** and gets **Connected**, the sign of a passed check. Had **Connection failed** come up, they would have turned to Troubleshoot CMEK for the fix.

The attachment can't be undone: a workspace's key can't later be removed or replaced, and Anthropic can't recover the protected data if the key is deleted.

| Stage | Tom (no Legacy ZDR) | Priya (Legacy ZDR) |
|---|---|---|
| Choose the workspace | Selects it in the top dropdown | Same |
| Reveal the field | Not needed | Selects **Standard data retention** so that **Encryption key** appears |
| Choose the key | Selects it under **Encryption key**, clicks **Save** | Same |
| Retention terms | Not needed | Clicks **Accept** on the data retention terms after **Save** |
| Acknowledge | Ticks the box confirming the CMEK documentation was read, clicks **Confirm** | Same |

Priya's path has two more actions than Tom's, one before the key field is visible and one after saving. Both admins finish with the message **Workspace settings updated.** Later, when each key takes effect, Anthropic's calls to it appear in their cloud provider's audit log.